Use the Batch API for all Claude API requests that have no one waiting on the answer, and reserve the interactive path for the remaining traffic. The Batch API returns results within 24 hours at 50% off every token. Splitting traffic this way counts as a free win on Claude Platform, meaning that spend goes down while output quality stays the same.